A developer runs a support-ticket triage bot for a bicycle retailer, built on the Claude API. She has a set of 200 labelled tickets and a script that scores the bot against them. Her improvement process so far is to tweak the prompt whenever a bad answer catches her eye, and she cannot say whether the bot is better than it was last month.

The `/claude-api hillclimb` command fits this situation. It runs a guided workflow for hill-climbing on an eval, which means iteratively improving a Claude-powered app against a fixed eval (a repeatable scored test of the app). She starts it with:

```
/claude-api hillclimb
```

Because the eval stays fixed while the codebase changes, each round's score can be compared with the starting point. The workflow goes through its steps in order and asks her to approve a plan before the improvement loop begins.